**Preventing accidental approval of file writes and shell commands**

File writes and shell commands can end up approved with no prompt in Claude Code if an auto-approval hook is scoped too widely. This happens with either an empty pattern or the catch-all `.*`, since both make the hook's allow decision cover all tool permission prompts. The safeguard is to match only what should always be allowed, for instance just `ExitPlanMode`. That restriction is written in the `matcher` field of the `PermissionRequest` hook.